Lena, a QA analyst, wants a shell script to ask Claude Code a question and hand the answer to another program. So far she has opened the interactive screen, copied the reply, and pasted it into a file by hand.

Two Claude Code flags remove the manual step. `--print`, short form `-p`, prints the response without interactive mode, a way of running that is called print mode:

```bash
claude -p "query"
```

The second flag, `--output-format`, chooses the shape of the output in print mode. Its three options are `text`, `json`, and `stream-json`. Because Lena's next program parses structured data, she picks JSON:

```bash
claude -p "query" --output-format json
```

Since `--output-format` applies to print mode, she keeps `-p` in the command whichever format she selects.